**My shell defines its own `which` function. Does Claude Code use it when Claude runs `which` in Bash?**

Since Claude Code 2.1.314, it does not. The release of October 30, 2026 changed the Bash tool's shell in two ways. It clears any `which` alias or function that it inherits, and it stopped passing exported `which` and `unsetenv` functions along to the commands it runs. As a result, `which` in the Bash tool's shell is the system command or the zsh builtin, and your custom definition is not the one that answers.